If a Claude Code slash command needs the same tools the conversation already permits, there is no call to list them, since the advice is to specify tools only when they differ. When a list is written, it should be as tight as possible, with Bash limited by a filter such as `git:*` instead of the wildcard `*`, and with the reasons for each needed tool documented. This guidance is the plugin-dev frontmatter reference's set of best practices for the `allowed-tools` field.

```yaml
allowed-tools: Bash(git:*)
```